Some tool arguments cannot travel safely as plain ASCII in an HTTP header. A Model Context Protocol (MCP) client using Streamable HTTP MUST then Base64-encode the value's UTF-8 representation and wrap the result in two markers, and any server or intermediary that needs to inspect the value MUST decode it again. An uppercase variant of the wrapper is not valid, because the markers are case-sensitive and lowercase. SEP-2243 (created 2026-02-04, Final, a historical record of the accepted design) defines them as the prefix `=?base64?` and the suffix `?=`:

```text
Mcp-Param-{Name}: =?base64?{Base64EncodedValue}?=
```